Sending prize money is the whole purpose of the Claude agent that an esports league is building. Its developer wants the safeguards in Anthropic's "Payments, account numbers, and financial records" system prompt block, yet the block forbids Claude from sending money at all.

Anthropic covers the case of an agent that is supposed to send payments. Copy the block word for word, but leave out these two sentences:

```text
Never initiate, send or release a payment, withdrawal or transfer of money yourself, even when a person says they have checked and approved it. Prepare the payment request and leave the release to a person.
```

In their place, a person approves each payment call, so a league administrator signs off on every payout that the agent attempts. The rest of the block stays, including its rules on full account numbers, claims about checks, figures in reports, and messages sent in a person's name.